`@microsoft/mxc-sdk` is the package through which the experimental MXC backend of the Anthropic Sandbox Runtime (srt) runs commands on Windows. It is an optional peer dependency that needs Node 24 or later, and users install it themselves. An embedder that bundles the SDK can instead pass it to `initialize()` as the `windowsMxcSdk` option, an object with its `probe()` and `spawn()`, and the package is then not resolved. Node 24 works with this backend. Bun needs a build whose `fs` streams accept `windowsHandle`.